**Q: My telemetry destination has `workspaces.type` set to `all`. I figured I could drop one noisy workspace from it with the remove call, but the API gave me a 400. What am I missing?**

A destination of type `all` has no workspace list, and the call you made works only by deleting an entry from such a list. That's why the Claude API's beta endpoint `DELETE /v1/organizations/telemetry_destinations/{destination_id}/workspaces/{workspace_id}` returns 400 for it.

The endpoint applies to destinations with an `include` list, where removal stops the workspace's spans, or an `exclude` list, where removal starts them. Keep the 400 apart from the 404, which means that the workspace you named isn't on the list.